**Why a gateway inside a declared block can still be refused**

Having the cloud gateway's address inside a declared public IPv4 block isn't sufficient for Claude Code's `/login` to accept it. The developer's machine must reach the gateway over a direct connection, and the address the machine uses on that connection must belong to the very block that contains the gateway. These requirements come with the managed setting `gatewayInternalNetworks`, available in Claude Code v2.1.268 or later, which adds listed blocks to the private addresses accepted by default.